A survey analysis service has submitted a large group of customer comments to Claude in one go. The developer now needs to know when the work is finished and how to read the answers without assuming that every request worked.

The submission is a Message Batch, created in the Anthropic TypeScript SDK with `client.messages.batches.create()`. A batch has been processed once `.processing_status === 'ended'`. From that point, `client.messages.batches.results()` takes the batch's ID and gives access to the results, which are read with `for await`:

```typescript
const results = await client.messages.batches.results(batch.id);
for await (const entry of results) {
  if (entry.result.type === "succeeded") {
    console.log(entry.result.message.content);
  }
}
```

Here `client` is the SDK client and `batch` is the object that `create()` returned. The check on `entry.result.type` limits the code to entries marked `"succeeded"`, and for those Claude's reply is in `entry.result.message.content`.